The cost-tracking sheet of a real-estate listing writer lists a model beside every streamed description. The value is copied from the first event and never touched again, and some rows turn out wrong.

The app streams with server-side fallback, the beta feature that retries a refused request on another model in the same call (header `server-side-fallback-2026-07-01`, on the Claude API and Claude Models on Google Cloud (Anthropic managed)). Under it, the model in `message_start` is a starting value only. Each later `fallback` block, which marks a handover, must overwrite it with `to.model`. In the Python SDK, with `stream` returned by a `stream=True` request:

```python
model = None
for event in stream:
    if event.type == "message_start":
        model = event.message.model
    elif event.type == "content_block_start":
        block = event.content_block
        if block.type == "fallback":
            model = block.to.model
```

If the stop reason is `refusal`, no model answered at all.